**A conversation about a caching bill: Claude Mythos 5 beside Claude Fable 5.2**

*Finance analyst:* Your forecast has a 200k-token codebase being read 50 times on Claude Mythos 5. What does that cost?

*Engineer:* Fifty reads of 200k tokens make 10 million tokens. The base rates are $10 per million tokens (MTok) of input and $50 / MTok of output, so uncached input would be $100. With prompt caching, which stores a prompt for reuse, a read is $1 / MTok, so those reads cost $10.

*Analyst:* And storing it?

*Engineer:* One 5-minute cache write at $12.50 / MTok comes to $2.50. One 1-hour write at $20 / MTok comes to $4.

*Analyst:* Can I assume that reads are always a tenth of the input price?

*Engineer:* Not across models. Ten percent holds for Claude Mythos 5. Claude Opus 5.6, Opus 5.5, Sonnet 5.6 and Sonnet 5.5 charge 5%. Claude Fable 5.2, Mythos 5.2, Fable 5.1 and Mythos 5.1 charge 2.5%.

*Analyst:* What would Claude Fable 5.2 do to my line?

*Engineer:* Its base price is $8 input and $40 output per MTok. At 2.5% of $8, a read is $0.20 / MTok, and the same 10 million tokens cost $2. It shares the 1M context, the 128K maximum output, always-on adaptive thinking and the `high` default effort with Claude Mythos 5. Its knowledge cutoff is June 2026, against January 2026.

*Analyst:* Is any other discount available on Claude Mythos 5?

*Engineer:* The Batch API takes 50% off both input and output.